**Questions and answers: listing files under a Managed Agents beta header**

*The Claude Files API's stable list endpoint pages with `page` and `next_page`. Why does my response also contain `has_more`?*

Your request probably carries `anthropic-beta: managed-agents-2026-04-01` without `files-api-2025-04-14`. That combination receives the stable shapes plus a compatibility allowance on `GET /v1/files`: the list includes `has_more`, `first_id` and `last_id` along with `next_page`.

*Can I keep paging with `before_id` and `after_id`?*

Under that header they are still accepted, but they cannot appear together with `page` or `ids[]`. Later Managed Agents beta versions get the plain shape, so code built on `page` and `next_page` suits both.

*How do I see only one session's files?*

Use `scope_id`, which limits the list to a single session's files when a Managed Agents beta header is present. SDK users reach it through the Files beta namespace, such as `client.beta.files` in TypeScript or `client.Beta.Files` in Go.

*Where do I pass the beta?*

Java uses `.addBeta()` and Rust uses `.add_beta()`. Go and C# use `Betas`, while Ruby, PHP, TypeScript and Python use `betas`.

*Will the beta namespace also add `files-api-2025-04-14`?*

That depends on the SDK release. It no longer sends that header starting with Python 1.2.0, TypeScript 0.122.0, C# 12.44.0, Go 1.68.0, Java 2.59.0, PHP 0.45.0, Ruby 1.67.0 and Rust 0.1.0, the first Rust release. Those releases return stable shapes with `Beta`-prefixed type names.

*Which files can I retrieve from the session?*

Files that the agent saved in `/mnt/session/outputs/` can be downloaded with the Files API.